**Pairing session notes: a first Cloud KMS key for Claude CMEK**

Tomasz, new to Google Cloud KMS, paired with Aroha to prepare a customer-managed encryption key (CMEK) for their Claude organization.

*Opening check.* Aroha asked three things before touching a terminal. Was the Cloud KMS API turned on? Did Tomasz hold `roles/cloudkms.admin`, or an equivalent that lets him create key rings and keys and set IAM policy on them? Had he been given the Anthropic organization ID? All three were in place.

*Outline.* She then listed the Google Cloud work in order: settle on a key ring, new or existing; create a key labeled with the organization ID; grant Anthropic's service account access to that key; and collect the key's full resource name for the person who adds it in Claude. Tomasz asked whether the CLI was mandatory. It is not, because the Google Cloud console covers the same four stages.

*Key type.* The key is symmetric and is used to encrypt and decrypt. Tomasz wrote the command:

```bash
gcloud kms keys create <your-key-name> \
  --project=<your-project-id> \
  --location=<region> \
  --keyring=<your-keyring-name> \
  --purpose=encryption \
  --protection-level=hsm \
  --labels=anthropic-org-<ORGANIZATION_UUID>=true
```

Aroha pointed at `--purpose=encryption` as the line that selects the key type. On the console's **Create key** page, the matching choices are Symmetric encrypt/decrypt for Purpose, Google symmetric key for Algorithm, and Generated key for Key material. She reminded him that `<ORGANIZATION_UUID>` must be lowercase.

*Assisted route.* Tomasz wondered whether any of this could be delegated. Claude Code can set up the feature from the prompt `/claude-api help me configure a customer-managed encryption key with Google Cloud KMS`.